The terminal shows a success message, and the developer of a courier firm's route-planning assistant reaches to close the ticket. An hour earlier, a failure at this same step had stopped an installation midway.

A passing setup run on a Claude Enterprise MCP tunnel still leaves a follow-up, and which one depends on what came before:

- **Setup interrupted an install or procedure:** go back and finish it.
- **Setup interrupted nothing:** check whether to switch to a certificate authority (CA) that setup added.

The courier firm is in the first situation, so the developer resumes the installation and completes its remaining steps. Had setup been rerun with nothing left half done, the CA check would come next. On Docker Compose, the setup log ends with `init completed successfully`. For a research preview tunnel, this applies only on release 3.0.0 or later.